**Q: Poking around the Anthropic Ruby SDK, I see both .rbi and .rbs files. My guess is that each set has its own type checker. Am I reading that right?**

You are. The Anthropic SDK for Ruby supports two separate type checkers, and each one verifies a different kind of file. Sorbet is used for verifying the `*.rbi` files, while steep is used for verifying the `*.rbs` files. CONTRIBUTING.md in the anthropics/anthropic-sdk-ruby repository gives contributors a single command to lint and typecheck, which runs the linters and the type checkers:

```bash
$ ./scripts/lint
```